After a two-day learning retreat, an energy utility's event app should list the Claude course records that changed during those days. The developer's draft downloads the whole history and discards most of it in a loop.

The Admin API can narrow Claude Academy enrollments by `updated_at` on the server. A start goes in `updated_at[gte]` or `updated_at[gt]`, and an end goes in `updated_at[lte]` or `updated_at[lt]`. These filters work only with `order_by=updated_at`, and each time must include a time zone:

```text
GET /v1/organizations/academy/enrollments?order_by=updated_at&updated_at[gte]=2026-10-08T00:00:00Z&updated_at[lt]=2026-10-10T00:00:00Z
```

The start of the window isn't exact: `updated_at[gte]` and `updated_at[gt]` can also return enrollments that last changed slightly earlier than the given time. If the retreat list must begin precisely at midnight UTC, the app should compare each returned `updated_at` with the start and drop the early ones.